**Seeing tool arguments, real names, and block reasons in Agent SDK telemetry**

Which file path a tool was given, which shell command ran, or which pattern was searched can be exported on the Claude Agent SDK's `claude_code.tool_result` events. One setting covers that and two further details. Real names of agents, skills, plugins, and MCP servers appear on cost and token metrics. When the auto mode classifier blocks a call, the policy or built-in rule it named appears as `classifier_category` on `claude_code.tool_decision`. Only a pipeline approved to hold such data should receive it. The setting is `OTEL_LOG_TOOL_DETAILS=1`.